**I assumed Haiku 5.5 has one flat per-token price however long my prompt is. True?**

No. On the Claude Platform, Claude Haiku 5.5 has two price tiers, divided at a prompt length of 100K tokens. All rates are per million tokens (MTok).

For prompts of 100K tokens or fewer, input is $0.10 / MTok, output is $0.50 / MTok, a cache read is $0.01 / MTok and a cache write is $0.125 / MTok.

Once a prompt exceeds 100K tokens, input becomes $0.50 / MTok, output $2.50 / MTok, a cache read $0.05 / MTok and a cache write $0.625 / MTok. The prompt caching rates in both tiers reflect a 5-minute TTL (time to live).